Pre-switch thinking blocks are treated differently by the Claude Opus 5.6 prefix check depending on the model a running conversation comes from. The check looks for changes to `system`, `tools`, or messages before a resent thinking block. From Claude Opus 5.5, Claude Sonnet 5.5, or Claude Sonnet 5.6, blocks created before the switch are checked too. From Claude Opus 5, 4.8, 4.7, 4.6, 4.5, 4.1, or Claude Sonnet 5, an edit can fail only once the conversation holds blocks from a model with preserved thinking, Claude Opus 5.6 being one example.